**Q: I manage a few hundred machines. Is there any way to tell from a script whether Claude Desktop has finished migrating from our cloud provider to Claude Enterprise, without asking every user?**

There is, on Claude Desktop 4.16336.0 and later. The app writes a status file named `history-import-status.json` for each user and updates it during the migration. Its `schemaVersion` is `1`, and a device-management script can read it.

Two details decide whether the script finds it. The file is in the user's `Claude` data folder, the one Claude Enterprise uses, and not in the `Claude-3p` folder. It's also written per user, so a script that runs as SYSTEM or root must read each user's own folder.